Dmitri is packaging a pull request review bot that other teams will run on their own machines. He wants its reviewer and tool list written in his Python code, with nothing drawn from whatever user, project, or local settings files those machines hold.

This is an SDK-only application in the Python Agent SDK: everything is defined programmatically, and `setting_sources=[]` opts out of filesystem setting sources. The reviewer is a subagent described with `AgentDefinition`.

```python
from claude_agent_sdk import AgentDefinition, ClaudeAgentOptions

options = ClaudeAgentOptions(
    setting_sources=[],
    agents={
        "code-reviewer": AgentDefinition(
            description="Reviews code changes",
            prompt="You are a code reviewer. Report issues in the diff.",
        ),
    },
    allowed_tools=["Read", "Grep", "Glob"],
)
```

He passes `options` to `query(prompt="Review this PR", options=options)`. The empty list needs a release newer than Python SDK 0.1.59, and managed policy still loads independently of `setting_sources`.